**Q: I inherited a service that runs on Claude Opus 4.6. What are its limits, and is there anything special about asking it for very long responses?**

Claude Opus 4.6 is an older Opus model with a 1M-token context window and a maximum output of 128K tokens. The catch for long responses is that large outputs require streaming, so have the service receive the response incrementally when it requests a lot of output. For reasoning, Claude Opus 4.6 supports adaptive thinking, and that is the recommended mode on this model. If you later consider upgrading, the current Opus is Claude Opus 5.6, which has the same context and output sizes.